Freelancer Wen has three working Python functions for a client's shop. Claude's response gives her a function name as a string and a dictionary of arguments, and she needs one tidy place that turns those two things into a real call.

The Claude Cookbook's customer service agent recipe (April 3, 2024) solves this for Claude API client-side tools, which are functions the developer runs at Claude's request. It uses a dispatcher named `process_tool_call(tool_name, tool_input)`:

```python
def process_tool_call(tool_name, tool_input):
    if tool_name == "get_customer_info":
        return get_customer_info(tool_input["customer_id"])
    elif tool_name == "get_order_details":
        return get_order_details(tool_input["order_id"])
    elif tool_name == "cancel_order":
        return cancel_order(tool_input["order_id"])
```

An if/elif chain matches the tool name. Each branch pulls the argument out of the input dictionary by the parameter name declared in that tool's schema, calls the function and returns its result.